# Planning memo: invoice fields that may be missing, in Claude's PHP and Java SDKs

Our invoice parser will use Claude structured outputs, which returns JSON that follows a schema derived from a class. Some invoices carry no discount, and we run both PHP and Java services, so this memo records what each SDK does.

**PHP model**

```php
use Anthropic\Lib\Attributes\Constrained;
use Anthropic\Lib\Concerns\StructuredOutputModelTrait;
use Anthropic\Lib\Contracts\StructuredOutputModel;

class Line implements StructuredOutputModel { use StructuredOutputModelTrait; public string $item; public int $quantity; }
class Vendor implements StructuredOutputModel { use StructuredOutputModelTrait; public string $name; }

class Invoice implements StructuredOutputModel
{
    use StructuredOutputModelTrait;

    public Vendor $vendor;
    public bool $paid;
    public ?float $discount;

    #[Constrained(itemClass: Line::class)]
    public array $lines;
}
```

The Claude PHP SDK reads the native PHP 8 types. `$item` and `$name` become `"string"`, `$quantity` becomes `"integer"`, `$paid` becomes `"boolean"` and `$lines` becomes `"array"`. The `float` type corresponds to `"number"`. `$vendor` is a nested object because `Vendor` implements `StructuredOutputModel`.

The question mark on `?float` makes `$discount` optional. Dropping it would make the field required, like every non-nullable property.

`$lines` receives an `items` schema because its element type is a nested model declared through `itemClass`. A `/** @var Line[] */` docblock would also declare it. A scalar list such as `int[]` or `string[]` gets only `{"type":"array"}`, with elements unconstrained.

**Java model**

The Jackson annotation that looks equivalent has no such effect:

```java
@JsonProperty(required = false)
public String discount;
```

The Claude Java SDK ignores `required = false`, and a schema derived from a Java class marks each property as required. The Java service must plan for `discount` as a required property.